**Agent routing profile endpoints in Zoom Contact Center?**

There are five operations on two paths, listed under the Routing Profiles tag in the partner-built Zoom plugin's Contact Center reference (`anthropics/knowledge-work-plugins`):

```
GET /contact_center/agent_routing_profiles
POST /contact_center/agent_routing_profiles
GET /contact_center/agent_routing_profiles/{agentRoutingProfileId}
PATCH /contact_center/agent_routing_profiles/{agentRoutingProfileId}
DELETE /contact_center/agent_routing_profiles/{agentRoutingProfileId}
```

On the collection path, GET lists agent routing profiles (`Listagentroutingprofiles`) and POST creates one (`Createanagentroutingprofile`). On the path with `{agentRoutingProfileId}`, GET reads a single profile (`getAgentRoutingProfile`), PATCH updates its details (`Updateanagentroutingprofile'sdetails`) and DELETE removes it (`Deleteanagentroutingprofile`). Paths are relative to the base URL `https://api.zoom.us/v2`.